**Export from Email Template Design – Automations.app: just the HTML file, correct?**

Not just the HTML. The plugin's `email-template-export` skill packages five things, according to its Claude marketplace listing:

1. HTML email templates
2. plain text
3. token mappings
4. an asset inventory, meaning a list of the assets
5. instructions

The listing says the package is for reuse or custom HTML import, so it is meant both for using a template again and for importing it as custom HTML. It also states that no account is required to create or export HTML with the plugin.